Two questions face an agent that has persistent notes attached in Claude Managed Agents: where are they, and what is in them? The first is answered without developer effort, because the system prompt automatically receives a note about every mounted memory store (a beta feature that keeps text documents across sessions). The second depends on text you write when creating the store, for example "Per-user preferences and project context." That text reaches the agent through the store's `description` field, named `Description` in the C# and Go SDKs.